**Missing, clashing or oversized: three Claude API rejections**

A URL with a wrong endpoint path or resource ID should be rechecked, because a resource that can't be found yields 404 `not_found_error`. A request can also collide with a resource's present state, as when someone else changed it at the same time or a unique value is taken. Settle that clash before trying again; it is reported as 409 `conflict_error`. Finally, a request with more bytes than its endpoint's maximum is refused with 413 `request_too_large`.